**Q: My routing layer picks a model family per job, and some jobs have Claude batch tool calls from a script. What do I put in the Haiku slot?**

Use Claude Haiku 5.5 (`claude-haiku-5-5`). It is the only Haiku model listed for programmatic tool calling, the Messages API feature that lets Claude call your tools from code in a code execution container. It appears for the Claude API, Claude Platform on AWS, Claude Models on Google Cloud (Anthropic managed), and Microsoft Foundry (hosted on Anthropic). Keep Claude Haiku 4.5 out of that slot: it accepts the required `code_execution_20260120` and later tool versions but doesn't support programmatic tool calling.